**Targeting a project's top-level `docs` folder in Claude Code**

A team may want a permission rule for edits to the `docs` folder directly inside the session's primary working directory. In Claude Code project settings, a single leading slash anchors at that directory, so neither a `/docs/` folder at the root of the filesystem nor a `docs` folder inside `.claude` is matched. The rule to put in `.claude/settings.json` is `Edit(/docs/**)`, shown here as a deny rule:

```json
{
  "permissions": {
    "deny": [
      "Edit(/docs/**)"
    ]
  }
}
```